**Decision guide: does a request fit the `video-game-studio` skill?**

The `video-game-studio` skill comes with Video Game Studio, a plugin in the Claude marketplace on claude.com. Five questions compare a game request with what the plugin's listing says.

**1. Is the game new or existing?** Either case fits. The skill's description says to use it when someone wants a game "made or improved."

**2. Is it 2D or 3D?** The description names both.

**3. Which genre is it?** Seven are listed: card, quiz, puzzle, arcade, racing, shooting and platformer. A request for one of these matches the description directly.

**4. What is the game for?** The description includes games given as a present and games built for a website.

**5. What result is expected?** According to the listing, a person describes a game idea to Claude and is playing it minutes later. What arrives, the listing says, is a finished game for the browser that has levels, sound and a real ending. The skill's own description adds that it makes the game look finished.

**Two sample requests**

Suppose someone wants a 2D quiz game as a present for a friend. That request asks for a game to be made, uses a listed genre and has a listed purpose, so it matches the skill's description.

A second person already has a 3D racing game and wants it improved for a website. Improvement, 3D, racing and website use all appear in the description of `video-game-studio`, so this request matches as well.